While a storyboard render was running, a screenwriting tool's Claude response ran out of room in mid-sentence. The Python program handled tool calls and finished turns, but it had no branch for a cut-off reply.

The render uses async tools on the Claude Messages API, in which a slow call is answered with `status: "running"` and completed later. Anthropic's example Python loop for this feature has a rule for the remaining case. When a response stops for a reason other than calling tools or ending the turn, such as `max_tokens`, the loop ends and leaves that response out of `messages`.

The loop's `finally` block then runs as it does on any exit. It adds unsent final results to `messages`, stops the work of each running call, and ends those calls with a `failed` result. A render still in progress would be stopped and recorded this way.